`processed-data-aggregate-document` and `calculated-data-aggregate-document` are two separate branches of the Allotrope Simple Model (ASM) hierarchy in the Field Classification Guide, a reference file of the instrument-data-to-allotrope skill in Anthropic's bio-research plugin. The first contains `processed-data-document[]` entries, and each entry has a `data-processing-document` plus the processed results. The second contains `calculated-data-document[]` entries.